**Q: I'm new to the single-agent-loop-kit. What should the check-in report contain after a subagent is folded?**

Anthropic's single-agent-loop-kit uses the layout in its `SKILL.md`: Found, Recommend and Need. After a fold, which turns a subagent into a skill and tools in the main agent, Found covers the comparison table, the result with and without the skill, every task that changed with its cause from the trace, any task whose route changed, edits to the main agent's prompt, and anything skipped. Recommend gives keep, fix or revert, or more reps when the result is unclear, with the reason. It also names the next worklist item with its token estimate from the baseline (`estimate.py`), shown next to what this run used. Need is a single question for the person.